**Support reply: "There is no Claude Opus 5.6 group in my rate limits"**

> We list our organization's limits with Claude Platform's Rate Limits API and search the group labels for "Opus 5.6". Nothing matches. Is the model missing from our limits?

Thanks for writing. The label is the wrong field to search. Each entry in the response is a rate limit group, meaning a set of limits that several models can share, and `group.display_name` doesn't have to name every member. Anthropic's sample response shows your case: the group `rlg_01Hq7YkP3mZ9dTwRx4cVbN2s` is labeled "Claude Opus 5.5", yet its `models` list is `["claude-opus-5-5", "claude-opus-5-6"]`. Claude Opus 5.6 and Claude Opus 5.5 share that entry's limits.

You can have the API do the lookup. Send a model ID or an alias as the `model` query parameter on `/v1/organizations/rate_limits`, and only the entry holding that string comes back. In Python, with your Admin API key in `ANTHROPIC_API_KEY`:

```python
import anthropic

client = anthropic.Anthropic()

rate_limits = client.organization.rate_limits.list(model="claude-opus-5-6")

for entry in rate_limits:
    print(entry.group.type, entry.models)
    for limit in entry.limits:
        print(f"  {limit.type}: {limit.value}")
```

Your existing loop needs no change, since the filtered result is read exactly like the full list: the same `for`, and the same `entry.group.type`, `entry.models` and `entry.limits`.

Two cautions before you ship this. A 404 from this call says that no group contains the string you sent; every model your organization has access to does match its group. And the filter belongs to the organization endpoint alone. `/v1/organizations/workspaces/{workspace_id}/rate_limits` won't accept `model`.